**A claude.ai marketplace after sign-out or an organization switch**

A marketplace added to Claude Code from claude.ai, registered under a local name such as `claudeai-organization-library`, depends on your sign-in for its plugin listing. If you sign out, or sign in to a different claude.ai organization, the marketplace stays configured but shows no plugins. Plugins you already installed from it are not lost and keep loading.